**Runbook: removing access under CVP Red Team Access**

This runbook is for customers that hold Red Team Access in Anthropic's Cyber Verification Program (CVP). An Approved User is a person admitted under the grant, and the Granted Workspace is the workspace that the grant covers. Two different clocks govern the removal of access.

**Case A: someone leaves or moves to other work.**
- Deadline: 3 business days.
- Action: remove the departed or reassigned Approved User from the Granted Workspace.
- Also remove that person's workload identities within the same window.

**Case B: a credential or identity is compromised.**
- Capability required: you must be able to revoke it within 24 hours.
- Scope: any compromised credential or identity.

The offboarding limit is counted in business days, while the revocation limit is counted in hours.

**The written procedure.** Red Team Access requires a documented procedure for suspected compromise or misuse of the grant. Two topics are mandatory in it: credential revocation and seat suspension. Suspicion is enough for the procedure to apply, and misuse is covered alongside compromise.

**Restoring service afterward.** Once a credential is revoked or a member is removed, the team may need a replacement. Only named administrators may add members, change roles, or create workload identities or credentials on the Granted Workspace. An engineer whose workload identity was revoked cannot create a new one unless that engineer is a named administrator.

Customers with Specialized Access have the same 24-hour revocation capability, 3-business-day offboarding limit, and named-administrator restriction. Their incident procedure must additionally cover notifying Anthropic.